Claude Opus 5 and Claude Opus 4.8 carry the same content moderation estimate: $180,500 USD per month for a platform handling 1 billion posts monthly. For either model, 28,600 MTok (million tokens) of input at $5.00/MTok costs $143,000, and 1,500 MTok of output at $25.00/MTok costs $37,500. The identical workload on Claude Haiku 5.5 is estimated at $3,610 per month. These are Anthropic's estimates, and actual costs might differ.